The single agent loop kit from Anthropic is applied to your own multi-agent system by copying its skill into your agent repo:

```bash
git clone https://github.com/anthropics/single-agent-loop-kit
cp -r single-agent-loop-kit/skill <your repo>/.claude/skills/single-agent-loop
```

The first command clones the repository, and the second places its `skill` folder under `.claude/skills/single-agent-loop`. After that, open Claude Code in the agent repo and say: `Run the single-agent-loop skill.`